**Server-side fallback is limited to the Messages API**

Server-side fallback, the Claude Platform beta that reruns a refused request on another model within the same call, is offered on one API surface: the Messages API. Managed Agents isn't covered by it. A developer building with Managed Agents therefore has to handle a refused turn separately and can't rely on server-side fallback to switch models.